**Design note: responsiveness metric for a chatbot built on the Claude API**

*Decision.* The team will track time to first token (TTFT) as the indicator of how responsive the chatbot is.

*Definition.* TTFT is a performance metric. It measures the time from a language model receiving a prompt to that model generating the first token of its output. A token is the smallest individual unit a language model works with; it may be a word, part of a word, a character, or a byte in the case of Unicode, and for Claude its length in characters varies by model and language. The lower the TTFT, the sooner the model begins its response.

*Why this metric.* Our users type a message and wait for a sign that an answer is coming. TTFT is particularly relevant to that situation: interactive applications, chatbots, and real-time systems where people expect quick initial feedback. A faster start makes the experience more seamless and engaging.

*What can move the number.* When TTFT changes, we will review four factors that can influence it:

- the size of the model
- the capabilities of the hardware
- network conditions
- the complexity of the prompt

*What users see.* Chat users read text, and tokens are typically hidden at that level. Internally, the characters sent to Claude are encoded into a series of tokens for the model to process. Tokens become relevant to the team when we examine exact inputs and outputs.